**Approvals under `async_tools={"type": "enabled"}`**

`async_tools={"type": "enabled"}` on a Claude Managed Agents session narrows what an approval holds. The call that waits for your decision is paused, and the rest of the agent's work carries on. A custom tool whose job is to ask a person therefore stops nothing else. Two placements do guard an action: `always_ask` on the tool that performs it, or an approval check inside your own code that performs it.